A user who has an invention written out in ordinary prose and wants the most relevant patents can get them inside Claude. From the same place, that user can read the claims of any patent, run a search of scientific literature, or retrieve patents that their organization has saved. These abilities come from the Patlytics connector, which its Claude marketplace listing presents as a set of structured, predictable tools and not as a black box.